Rotating secrets eats a recurring slot in a platform engineer's calendar. Every service that calls the Claude API holds a key, and each key must be kept somewhere, replaced periodically, and watched in case it slips into a log or a repository. He asks whether those chores can be removed instead of automated.

With Workload Identity Federation, his services authenticate to the Claude API using short-lived OIDC tokens. Those tokens come from the identity provider his organization already runs. Because the workloads present these short-lived tokens, there is no long-lived API key to store, rotate, or leak. He configures issuers and federation rules in the Claude Console, and from then on the SDKs handle token exchange and refresh.